The public Explore page in Claude can be browsed by anyone without logging in. It exists alongside the Explore page where users on eligible Team and Enterprise plans find artifacts shared by coworkers. One regional limit applies: the public page isn't available in the EU or UK. Anthropic described it in the Claude changelog entry of December 9, 2026, which announced the Explore beta.